**Q: Our security team wants to know when someone turns on Google Drive for our Claude organization. Does that show up anywhere?**

Yes. The Claude Compliance API's activity feed, `GET /v1/compliance/activities`, returns an activity of type `claude_gdrive_integration_created` when a Google Drive integration is enabled for the organization. The object always has an `integration_id`, a tagged ID that looks like "claude_sync_source_01HX...", and an `actor` showing who did it. Two fields are optional: `folder_id`, which identifies the Drive folder the integration is connected to when that folder is known, and an `attestations` array. To pull only these events, filter by type:

```
GET /v1/compliance/activities?activity_types[]=claude_gdrive_integration_created
```

Write your parser so that a missing or null `folder_id` doesn't break it.